The Sigma connector is an entry in the Claude marketplace with the tagline "Query, search, and explore your data with Sigma." Once it is added to Claude, a user can explore the data they have in Sigma, search it, and run queries against it. All three activities take place directly from the Claude interface. Among the connector's listed tools are two named `search` and `query`.